At month's end, a developer at a recipe-planning app copies January's Claude spending from Console screens into a ledger. One scripted call would save the chore.

The legacy Usage and Cost API, supported for Claude Console organizations, has a cost endpoint for this. The cURL request below covers January 2025 and groups costs by workspace and by description:

```bash
curl "https://api.anthropic.com/v1/organizations/cost_report?\
starting_at=2025-01-01T00:00:00Z&\
ending_at=2025-01-31T00:00:00Z&\
group_by[]=workspace_id&\
group_by[]=description" \
  -H "anthropic-version: 2026-10-21" \
  -H "x-api-key: $ANTHROPIC_ADMIN_KEY"
```

`starting_at` and `ending_at` set the period, and `group_by[]` is repeated once for each dimension. The endpoint is part of the Admin API, so this example sends a Console Admin API key in `x-api-key`; a key scoped to a single workspace doesn't work. New integrations should use the Usage and Cost Analytics API (beta).